A developer building a restaurant kitchen assistant on the Claude Messages API had written a custom tool called `wait` that quotes table wait times. After adding support for slow jobs that report back later, every request came back as a 400 `invalid_request_error` containing `Tool names must be unique`.

The API returns this error when two entries in `tools` share a name. Here the collision came from async tools, which let a tool call send a running result first and further results later. Async tools use the wait tool, and its name is always `wait`. The kitchen tool had the same name.

Since the wait tool's name is fixed, the custom tool is the one that changes. The developer renames it to something distinct, such as `table_wait_estimate`, and also renames that tool's earlier calls in `messages`. Every other custom tool needs its own name as well.